# Briefing: Competitive Intelligence in the initiating-coverage Skill

**Subject.** Step 4, Competitive Intelligence, belongs to Task 1 (Company Research) of the initiating-coverage skill in Anthropic's anthropics/financial-services repository.

**Who counts as a competitor.** The step identifies 5-10 competitors of three types. Direct competitors share the company's products or markets, indirect competitors offer substitute solutions, and emerging competitors are disruptors. The company's own competitor list in its 10-K filing is also checked.

**How each is researched.** The competitor's website is visited and, if it is public, its SEC filings are reviewed. Key products, positioning and differentiators are noted, and market share is estimated when data is available.

**Where industry evidence comes from.** Besides competitor sites and filings, Task 1's secondary sources are industry research reports (Gartner, Forrester, IDC and others), news articles, trade publications, market research reports and key executives' LinkedIn profiles.

**What the framework contains.** Competitors are mapped on key dimensions such as price, features and scale. The company's competitive advantages and vulnerabilities are identified, and switching costs and network effects are assessed.

**What gets written down.** Four questions are answered: who leads the market, where the company ranks, what its unique differentiators are, and what competitive threats it faces.

**Place in the wider task.** Competitive landscape and market share are one entry on Task 1's list of information to extract. The others are founding date, headquarters and employee count; revenue size and growth trajectory if available; products and pricing; customer segments and case studies; management track records; industry trends and growth drivers; and regulatory considerations. Financial metrics stay high-level and come from 10-K prose rather than detailed extraction.